A solar-installer quoting tool runs its agents with tight network rules. The lead agent's only server host is on the permitted list, yet starting a session returns a 400 error. The overlooked piece is a roof-measurement helper that is listed for background runs and declares a server of its own.

In Claude Managed Agents (beta), a `limited` environment checks more than the session's agent. Session creation fails with a 400 error when that agent, or any agent in its `subagents.predefined_agents` or `workflows.predefined_agents` list, declares an MCP server whose host is missing from `allowed_hosts`.

There are two fixes. Add the roof-measurement server's host to `allowed_hosts`, or set `allow_mcp_servers` to `true` in the environment's networking, which turns this check off. The two lists are part of the `multiagent_20261001` type, unavailable on Amazon Bedrock.